A warehouse supervisor messages the maker of a shift-handover summarizer: summaries stopped, and she can't find anything to fix. The app's log shows this refusal from the Claude API's `/v1/messages` endpoint:

```json
{
  "type": "error",
  "error": {
    "type": "billing_error",
    "message": "...",
    "details": {
      "error_code": "linked_organization_spend_limit_reached"
    }
  }
}
```

This `402` comes from Claude Platform OAuth linked billing (beta), which charges the warehouse company's Claude organization. The fix needs a person there with the Admin or Billing role, so the supervisor may have to pass the ticket on. The response doesn't name the cause, so that person should go through three Claude Console pages:

1. Set or raise the spend cap for the app on its page under platform.claude.com/keys/linked-platforms.
2. Raise the organization's monthly spend limit at platform.claude.com/spending/spend-limits.
3. Buy credits at platform.claude.com/spending/billing.

Resending the same request doesn't help while the cause lasts.